**Q: Before I point `design-space-explore` at a released part, I want to confirm something. The claude-for-manufacturing plugin is supposed to leave my original CAD model alone, correct?**

Correct. The variant manifest contract in Anthropic's claude-for-manufacturing plugin says the base model is never modified. Variants are either new documents or clearly named configurations.

The manifest identifies the original in its optional `base_model` header field. When present, that object carries `document_ref`, `name` and `version`, and for a hand-authored manifest it is null. The contract's worked example, a bracket study, records it this way:

```yaml
base_model:
  document_ref: "fusion://Fairview/BracketUpper/v7"
  name: "Bracket, Upper, 4471"
  version: 7
```